An agency's head of strategy notices that his most experienced people lose their mornings to gathering numbers and writing status updates. He wants to know how much of that time another firm has managed to recover. According to Anthropic's case study of JAKALA, the Milan-based data and AI company, roughly 70 percent of the senior time previously spent on data assembly, reporting and status documentation moved to strategic and advisory work. The result applies to client accounts running JAKALA's hybrid agent model, where Claude-based agents work alongside human teams.

The starting point helps him read the figure. Before the change, JAKALA's senior planners on multi-market accounts spent 40 to 60 percent of the week assembling data, building reports and stress-testing hypotheses. The 70 percent describes the share of that assembly, reporting and documentation time that shifted, and it is not a share of all working hours.